**Q: I just installed Claude Code. Do I have to set up a pile of add-ons before it can do real work?**

No. Claude Code pairs a model that reasons about your code with built-in tools for file operations, search, execution, and web access, and those tools cover most coding tasks. On top of them sits an extension layer, which you add for three purposes: customizing what Claude knows, connecting it to external services, and automating workflows. That layer consists of CLAUDE.md, output styles, skills, code intelligence, MCP, subagents, dynamic workflows, cross-session messaging, hooks, and plugins with their marketplaces. For example, MCP connects Claude to an external service such as your database, and a hook runs automation when Claude Code reaches a lifecycle event.